On Claude Platform on AWS, the ID that a request gives for External Storage (a bucket registered through the Claude API's beta `/v1/organizations/external_storage` endpoints) can be rejected. A value is refused if it is not a bucket ARN and not an `estrg_` ID either. An `estrg_` ID is also refused when the storage it identifies is AWS storage. Either mistake produces HTTP status 400 with the error code `invalid_storage_arn`:

```
error_code: "invalid_storage_arn"
```